`credentials.retrieve`, `credentials.update` and `credentials.delete` are the beta methods in the Anthropic Python SDK that act on one credential of a Claude Tag bundle. All three call /v1/organizations/claude_tag/bundles/{bundle_id}/credentials/{credential_id}. `retrieve(credential_id, *, bundle_id)` uses GET and `update(credential_id, *, bundle_id, **params)` uses POST, and each returns a `BetaClaudeTagBundleCredential`. `delete(credential_id, *, bundle_id)` uses DELETE and returns a different type, `BetaClaudeTagDeletedBundleCredential`. Here `client` is an SDK client and `params` holds request parameters:

```python
creds = client.beta.organization.claude_tag.bundles.credentials

creds.retrieve(credential_id, bundle_id=bundle_id)
creds.update(credential_id, bundle_id=bundle_id, **params)
creds.delete(credential_id, bundle_id=bundle_id)
```